Before signing off on a launch, a quality assurance lead needs to see how a self-adjusting website treats very different visitors, and writing a test script for every path is out of reach. Netomi's Experience Simulator addresses this for its Agentic Digital Experience (ADX) product. According to Netomi President Justin Wexler, teams use it to watch how ADX responds to synthetic customers who have different histories, goals and circumstances. They refine their objectives and policies before deployment, and once the experience is live they measure it against those same objectives and policies. Wexler's point is that the team directs the outcomes it cares about without having to script every possible customer journey.